Fail-closed handling doesn't stop traffic that was never sampled. In Claude Enterprise's Inference hooks, a request or file that falls outside the rollout share skips the AI security server and continues, even under **Block the request**. Sampling is decided by one roll per request, valid for the entire conversation turn, so some turns of a conversation may be inspected and others not. The share, meant for bringing a server up gradually, runs from 0 (no inspection) to 100 (all of it) and is set in **Requests inspected (%)** under **Rollout**.